**Flashcards: naming fallback models and knowing when not to**

These cards cover server-side fallback, a beta feature (`server-side-fallback-2026-07-01`) in which the Claude API reruns a request on another model after a safety classifier refuses it.

**Front:** You tested one model and want it to take over. How do you say so?
**Back:** Put it in the `fallbacks` list as an object, for instance `{"model": "claude-opus-5"}`.

**Front:** How long can that list be?
**Back:** Up to three models.

**Front:** May any Claude model be listed?
**Back:** No. Each has to be a permitted fallback model of the model named in the request.

**Front:** A `claude-opus-5-5` request carries `[{"model": "claude-opus-5"}, {"model": "claude-opus-4-8"}]` and is refused in a retryable category. What runs?
**Back:** `claude-opus-5` goes first, `claude-opus-4-8` second. The API halts at the first answer.

**Front:** Must every attempt use the request's `max_tokens`?
**Back:** No. A list entry can change settings such as `max_tokens` for its attempt.

**Front:** Which API and platforms offer the feature?
**Back:** The Messages API alone, in beta on the Claude API and on Claude Models on Google Cloud (Anthropic managed).

**Front:** A Managed Agents turn is refused. Does server-side fallback help?
**Back:** It does not; that turn needs different handling.

**Front:** Your language has no SDK, or you call over HTTP. Which option fits?
**Back:** Server-side fallback. It also fits when one request should yield an answer.

**Front:** When is client-side fallback the choice?
**Back:** When you want the SDK to retry, or your model or platform is not covered by the server-side feature.

**Front:** Your app's logic picks the next model. What then?
**Back:** Retry the refused request on another model yourself.